**Does an agent read every installed Agent Skill in full up front?**

*If I install lots of skills, I figure the agent swallows all their files at launch. Is that how it works?*

No. Agents load Agent Skills by progressive disclosure, which means they pull in more detail only as a task calls for it. There are three levels, in this order:

1. **Metadata:** the `name` and `description` of each skill, loaded at startup.
2. **Instructions:** the full `SKILL.md` body, loaded when that skill is activated.
3. **Resources:** other files, such as those in `scripts/`, `references/` or `assets/`, loaded only when required.

Skill authors should structure their work around these levels, for example by moving detailed reference material out of `SKILL.md` and into separate files.